**My laptop has Helm 4.0.0. Fine for deploying self-hosted Claude Managed Agents to GKE?**

Check the cluster version first. On GKE 1.36.3-gke.1767000 or later, avoid every Helm version from 4.0.0 through 4.1.0, and yours is the first in that range.

The trouble doesn't show up on day one. The sandbox chart, `cma-sandboxes`, which runs the dispatcher and the sandbox pods, installs with those versions. It can then refuse a later `helm upgrade`, which is the command you'd use to apply a change to `cma-values.yaml`. Switch to a Helm version outside that range before you install.